**Q: How does Anthropic defend Claude's browser and computer use against malicious instructions planted in pages?**

Anthropic describes three layers of defense against prompt injection in its May 2026 article "Best practices for computer and browser use with Claude". The first is training-time robustness, meaning resistance built into the model during training. The second is real-time classifiers that scan incoming content for attacks. The third is continuous red teaming: Anthropic's security researchers keep probing the defenses, and Anthropic takes part in external adversarial evaluations to benchmark robustness against evolving attack techniques. As of May 2026, Anthropic said it had kept investing heavily in all three since its initial computer use research preview, with each new model generation getting stronger training-time defenses and more capable classifiers.